A landscaper's office manager checks the posting schedule on a Trello board and worries that a later session will put a second copy somewhere else.

The social-content-engine skill in Anthropic's Small Business plugin handles this with one line. It keeps its working record as `content-calendar.md` in the working folder, and a `Home:` line at the top records where the owner views the calendar. The line takes one of three values:

```
Home: artifact
Home: notion: <page name or link>
Home: trello: <board name>
```

`artifact` is the default. That line is how the choice survives between sessions, so the skill tells Claude to read it first on every run and update that home, never a second one. If the file has no `Home:` line, the home is the artifact.